**When to skip extended thinking**

Extended thinking lets Claude, including Claude Opus 5, reason step by step before responding, but it is not worth using for every request. Skip it for simple classification, extraction or boilerplate. On those tasks it adds latency and cost, since the reasoning consumes tokens, and the results do not improve. The feature is meant for hard problems with trade-offs.